**Layout style notes of anthropic-sdk-rust**

The style notes in the anthropic-sdk-rust CLAUDE.md require one `use` statement for each crate, in examples too. The script `./scripts/format` combines them in code, while a plain `cargo fmt` does not. A module with child modules is `foo/mod.rs`, not `foo.rs` beside `foo/`. The `json!` macro is laid out like JSON, on one line if it fits and otherwise one key a line, and rustfmt leaves it alone:

```rust
json!({ "a": 1 })
```